**Three kinds of tool change, one entry in the beta list**

A Claude Messages API session might withdraw a tool by name, offer a declared tool by name, and introduce a new tool with its full definition. The first two changes work by reference and the third works by value. All three are switched on by a single beta header, `inline-tools-2026-09-15`, available on the Claude API, Claude Platform on AWS, Claude Models on Google Cloud (Anthropic managed) and Microsoft Foundry. Adding `mid-conversation-tool-changes-2026-07-01` beside it isn't needed. In the Python SDK, the argument to `client.beta.messages.create` is:

```python
betas=["inline-tools-2026-09-15"]
```